**Picking one number and one color for a tiny indicator**

Noor's menu-bar utility has room for a single percentage and a colored dot. She wrote rules to show the highest meter and turn it red past a threshold she guessed.

The TypeScript Agent SDK hands her the server's own choices. In each row of `SDKUsageReport.rate_limits.limits`, `severity` is the server's reading for a meter's color, such as `normal`, `warning` or `critical`. `is_active` is `true` on the row the server picks for a single-value indicator to show.

```typescript
const row = report.rate_limits?.limits?.find((r) => r.is_active);
console.log(row?.percent, row?.severity);
```

Here `report` is the `SDKUsageReport`, the experimental structured `/usage` report exported from Agent SDK v0.3.273. Versions matter: before Agent SDK v0.3.277, the type declared `severity` and `is_active` as optional and nullable, and a row could arrive without them. Code that supports those earlier releases has to handle their absence.